A developer maintaining a podcast show-notes generator wants to know which of three Claude models would finish fastest. One colleague suggests swapping the model name and starting a stopwatch. Another wants the whole codebase converted for each candidate first.

The right amount of work lies between the two. On the Claude API, switching models is a migration, because a candidate model can have breaking changes. Before timing a candidate, apply that model's breaking changes, as listed in Anthropic's migration guidance, in a test runner or behind a flag. The candidate then runs as it would ship, and the timings describe the configuration users would get.

A full migration is needed only for the model finally chosen. So she prepares three small test configurations, compares them in seconds per completed task on her eval of sample episodes, and then carries out the complete migration once, for the model the team moves to.